`experimental-claude-tag-2026-10-21` is the beta header of the Claude Tag API. The API has beta status and is available to Claude Enterprise organizations only. It covers reading and changing Claude Tag Bundles, including their instructions, their GitHub repository lists, and their attachments to Slack channels and Slack workspaces. Its Bundle resources sit under `beta/organization/claude_tag/bundles`.